**Q: Two of our admin scripts sometimes update the same Claude Tag bundle's plugin list close together. Do the two lists get merged?**

They don't merge. On the Claude API's beta Update Bundle Plugins endpoint for Claude Tag (`POST /v1/organizations/claude_tag/bundles/{bundle_id}/plugins`), the later of two updates wins. A request that sends `plugin_ids` replaces the Bundle's whole Plugin list, so the Bundle ends up holding what the later request sent.

Suppose one script sends the existing list plus Plugin A, and the other then sends the same original list plus Plugin B. The Bundle ends up with B and without A, because the later list didn't include A. To have both, the later request has to carry both in `plugin_ids`.